# Design note: why the Claude Approvals starter policies need two writers

**Context.** Claude Approvals reports, as a check on each GitHub pull request, whose approval is still missing. Its rules are stored inside the repository they govern, at `.claude/approvals.yml`, so an edit to the rules is itself a change that the rules cover.

**How the starter policies handle this.** Both of them end with a rule that requires two people on a change under `.claude/`. The starter policy "Keep two people on each change" shows it as the second rule:

```yaml
# .claude/approvals.yml
version: 1
mode: observe
rules:
  - purpose: "A change takes two people."
    paths: ["**"]
    verdict: { claude: comments, seats: 2 }
    advisory: [claude/code_review]
  - purpose: "A change in a .claude folder takes two people."
    paths: ["**/.claude/**"]
    nested: inherit
    verdict: { claude: comments, seats: 2 }
```

In this policy both verdicts read `claude: comments`, so Claude never approves, and every change asks for two people. The `advisory` entry in the first rule lists `claude/code_review`, which means pull requests can get a billed Code Review even though Claude only comments.

**Consequence for staffing.** The policy file's path falls under `.claude/`, so editing an enforced policy takes two people. Enforcement is the state in which the check can block a merge. A repository needs two people with write access before it enforces this policy or the other starter, "Let Claude approve when Code Review passes".

**Consequence for GitHub permissions.** Making the **Claude Approvals** check a required one is a separate step with its own conditions. It calls for admin access to the repository on GitHub, and a private repository must also be on a paid GitHub plan.